Ownership of trust boundaries, key custody, egress and hardening falls to the customer in one particular arrangement of Claude Managed Agents: the one where the customer runs the sandbox. A team prepared to take on those four areas is looking at self-hosted sandboxes. The identifiers to know are `ANTHROPIC_ENVIRONMENT_KEY` and the configuration shown here.

```
config: {type: self_hosted}
```